The first fast check in the Slop Test, the draft-review file of the outreach-composer skill in Anthropic's small-business plugin, asks "Would the owner say this sentence out loud?" Claude is told to read the sentence aloud in the business owner's voice and to rewrite it if it sounds like a brochure. The file describes business email that nobody would ever say as "the most common tell there is."